A developer who works on Netlify projects in Claude Code may want Claude to have platform knowledge on hand for tasks like writing functions, setting up a database or deploying a site. The Claude plugin marketplace carries a plugin built for this purpose. According to its listing, it brings comprehensive Netlify platform knowledge straight into Claude Code. The plugin is named Netlify Skills.